**The /research-memo custom skill**

`/research-memo` is a skill that a user creates after running a legal research memo in Claude Cowork. It saves the workflow with the user's own standards built in. A prompt like this one creates it:

```
Make what we've done in this task so far into a skill called /research-memo, with my house format, citation style, and jurisdictions built in.
```

Shared with teammates, the skill makes every memo read the same way, whoever picks up the request.